Administrators of Claude Code have three options for governing MCP servers across an organization: limit what users may add or connect to, roll out a fixed set, or hand everyone remote servers that sit next to their own. All three fall under MCP server control. It is configured with a deployed `managed-mcp.json` file or with the managed settings keys `allowedMcpServers`, `deniedMcpServers`, `allowManagedMcpServersOnly`, and `managedMcpServers`.